**Status line that shows what the agent is about to do**

*Fun little feature: while a tool runs, I want to display Claude's "let me check the supplier" remark. I use `claude-opus-5-6` with thinking on, Python SDK. Which block type should I read?*

Read two types. In a thinking-enabled tool loop on the Claude API, a note that `claude-opus-5-6` writes ahead of a tool call comes as text, or as thinking when the note is a progress update. A handler that watches only `text` blocks misses the second case.

```python
for block in response.content:
    match block.type:
        case "thinking" if block.thinking:
            print(f"[thinking] {block.thinking}")
        case "text":
            print(f"[text] {block.text}")
```

Set `thinking={"type": "adaptive", "display": "summarized"}` so that thinking blocks have printable text.